**Q: What does the designer agent in Harness Loop work on, and at what point would I bring it in?**

Bring it in before any interface component is built. The designer is the owner of stage 1, UI design, in Harness Loop by Thinh Le, a Claude marketplace plugin whose five stages are UI design, technical design, write, review and verify.

Its scope covers the visual system, tokens, and named screens together with their states. According to the plugin's listing, the designer also renders and checks its own designs. The skill for the same stage is harness-ui-design, which is conditional and is used before building or changing a user-facing interface, such as new screens or visual changes.